Priya maintains an internal tool that drafts training manuals for a hotel chain, calling Claude Opus 5.5 through the Claude API. One manual ran so long that the reply ended before the final chapter, and she wants the remainder without starting over.

On a current model, the way to get it is a new user turn. She continues the conversation with a message in the `user` role such as "Continue exactly where you left off." The same approach applies to Claude Sonnet 5.5, Claude Fable 5.1 and Claude Haiku 5.5.

An older method, assistant prefill, ends the request with the unfinished text as an assistant message. Priya should avoid it, because all four current models return a 400 for a request that ends with an assistant message. Only the legacy Claude Haiku 4.5 accepts that form of continuation.